A construction project management vendor serves Claude through Amazon Bedrock. One contractor wants retained conversations in its own bucket, while another has no wish to run any storage. The vendor's architect wonders whether one arrangement has to cover both.

Enterprise Frontier Safeguards (EFS) lets a platform, the company serving Claude to its own customers, make this choice per customer. For each eligible end customer, the platform decides who holds the S3 bucket and the KMS key. The holder also takes on reviewing Safety Cases.

For the first contractor, the customer holds the bucket and key. Its data goes to its own bucket, and it reviews the Safety Cases. For the second, the vendor holds them, so the data lands in the vendor's bucket and the vendor does the reviewing.

Both arrangements apply only to end customers who are eligible for EFS. The architect raises the review duty when discussing storage with each contractor.